The `claude_args` input of the Claude Code Action issue triage example allows two Bash tool patterns, one for `./scripts/gh.sh` and one for `./scripts/edit-issue-labels.sh`. The workflow depends on both scripts, so `scripts/gh.sh` and `scripts/edit-issue-labels.sh` must be present in the repository that runs it. Examples of them are in the `scripts/` directory of the anthropics/claude-code-action repository.

```yaml
claude_args: |
  --allowedTools "Bash(./scripts/gh.sh:*),Bash(./scripts/edit-issue-labels.sh:*)"
```